**Will a vanishing instruction force a long chat to be reprocessed?**

Consider a 40-turn tutoring chat on the Claude API with prompt caching enabled. The latest student turn carries the `cache_control` breakpoint, and a one-turn system instruction follows it. Claude replies, the student writes again, and the instruction stops rendering. The new request still matches the cache through the marked student turn, and just the one assistant reply after the instruction is reprocessed. Breakpoints further back keep matching too.

This is the caching behavior of turn-scoped system messages, set with `clear_at: "next_user_message"` and available in beta through `mid-conversation-system-clear-at-2026-08-21`.